Knowing which person is behind a model call isn't possible from a token that names only the server's Azure identity. On a self-hosted Claude Managed Agents server, that is the kind of Microsoft Entra ID token that `supplier: azure` provides, so test it with one turn through the gateway, using your servers' intended identity, before depending on it. For a model gateway that has to identify the person calling, choose the supplier built around your own assertion callback: `oauth_exchange`.